Elena restores vintage motorcycles and has been loading repair manuals into a Claude project for months. She worries that the next batch will be too much for Claude, and she has started planning to delete older manuals or name the right file in every question.

Projects scale on their own. When project knowledge approaches the context window limit, Claude automatically switches to Retrieval Augmented Generation (RAG): instead of loading everything at once, it searches the project's files and retrieves only what is relevant to the question. This expands the project's capacity by up to 10x while maintaining response quality. Elena doesn't have to tell Claude which manual to open. She may notice a visual indicator once the project is RAG-enabled, but the experience should feel the same: she can still upload documents, chat and get context-aware responses.